**Safety comes first on both sides of the handoff**

A safety-critical stoppage must not land in a production report as one more line ordered by minutes of downtime. In the claude-for-manufacturing plugin, `breakdown-diagnosis` raises any safety implication ahead of its diagnosis, and `daily-production-report` has to preserve that order by putting the stoppage at the front. The downtime record carries the signal across in a boolean that is required and has no default value: `safety_flagged`, one of three fields the contract says carry real weight.